A finance team that wants Claude to break variances down by its own drivers, flag whatever crosses its thresholds, and deliver workpapers in the house format can get that from `/variance-analysis` and `/reconciliation`. The skills need customizing first: an ERP or data warehouse as the connection, the chart of accounts, materiality thresholds, and close calendar as shared standards, and the prior period's close package plus a memo template as references. These steps customize the pre-built Finance plugin from Anthropic.